**Decision guide: does Anthropic's large-codebase guidance fit your environment?**

Anthropic's May 14, 2026 article "How Claude Code works in large codebases" describes patterns for deploying Claude Code at scale, and its guidance assumes a conventional setup. Three checks show whether your environment matches the one that Claude Code is designed around.

1. Are engineers the primary contributors to the codebase?
2. Does the repository use Git?
3. Does the code follow standard directory structures?

**If all three answers are yes,** you have what Anthropic calls a conventional software engineering environment. Anthropic says that most large codebases fit this mold, and that the patterns in its article have worked across many of its customers.

**If your setup is non-traditional,** plan for additional configuration work. Anthropic names three kinds of setup that require it:

- game engines with large binary assets;
- environments with unconventional version control;
- codebases to which non-engineers contribute.

Two of these mirror the checks above. Contributions from non-engineers depart from the first check, and unconventional version control departs from the second.

**If complexity remains after you apply the patterns,** the general guidance has reached its limit. Anthropic states that any remaining complexity requires judgment specific to your codebase, your tooling and your organization. This is the point at which Anthropic's Applied AI team comes in: it works directly with engineering teams to translate the patterns into an organization's specific requirements.